Metal, the Claude marketplace listing tagged "Access your deal intelligence", provides three list tools and two activity tools. For lists it offers `list_lists`, `get_list` and `get_list_entries`. For activities it offers `get_activities` and `get_activity`. Both lists and activities are among the firm records that Metal's description says a user can search.